**Q: My agent's work runs across several sessions, and each new one starts with no idea what happened before. How does cwc-long-running-agents deal with that?**

It uses a primitive called the agent-maintained handoff. In anthropics/cwc-long-running-agents, the agent writes its own progress notes and commits to git so that the next session picks up cleanly. Two files implement it in Claude Code: `CLAUDE.md` and `hooks/commit-on-stop.sh`. Enforcement is by convention, with the hook as a backstop, and `commit-on-stop.sh` catches whatever is still uncommitted at session end. If you are building on the Agent SDK, the equivalent is a system prompt plus a `Stop` callback.